`~/.claude/remote-settings.json` is Claude Code's cached copy of your organization's server-managed settings. It contains `{}` when the organization has configured none, and it's present only when the session fetches those settings. Claude Code checks for updates at startup and then hourly during a session. The retention sweep doesn't remove the file, but Claude Code deletes it when you log out.